To let users read the key ideas behind Claude's answer, a Claude API request can set thinking `display` to `"summarized"`. The text returned in `thinking` is then a condensed account from a separate model, not the raw reasoning, and it never reaches the model that reasoned. Estimating output tokens from the length of this text would be a mistake, because the count covers the complete thinking rather than the summary.